**Q: I only care about organization setting changes. Can I narrow the Compliance API activity feed, or do I have to pull everything?**

You can filter it. The Claude Compliance API endpoint `GET /v1/compliance/activities` lists activities for the authenticated tenant, which is your parent organization, or the organization itself if it has no parent. Its optional `activity_types[]` query parameter takes an array of type names, including the organization-setting events whose names start with `org_`:

```
GET /v1/compliance/activities?activity_types[]=org_cowork_enabled&activity_types[]=org_cowork_disabled
```

One restriction applies: `activity_types[]` cannot be combined with `exclude_activity_types[]`, so a request either includes types or excludes them. Results are paginated, and a page can hold fewer than `limit` activities while `has_more` is `true`, so continue paging until `has_more` is `false`.